An electrician sent a dental office a bill dated in late December, and the office paid it in the second week of January. The office manager asks which year that money counts toward on the contractor list. The guide for the tax-season-organizer skill, in Anthropic's small-business plugin, says that 1099 totals go by payment date, so a bill dated in December and paid in January belongs to the later year. For Xero, the skill has Claude read the payment date from the bill's payments, or from `fully_paid_on_date` where the connector exposes that field. Claude pulls bills from both calendar years around the boundary, since a bill's date and its payment can fall in different years, and then sums the amounts per contact by payment year.